ABC Legal's steering committee, 15 employees who were not software developers, all had working Claude Managed Agents within a week of starting. They then returned to their teams and trained others, and within a month roughly 50+ agents were running across the legal document delivery company. Every agent has a name, an owner and a single job. As of Anthropic's August 17, 2026 customer story, ABC Legal had an agent at most stages of the legal filing process and the operations around it.